# A tour of four fields on a Claude Enterprise plugin object

`GET /v1/organizations/plugins/{plugin_id}` in the Plugins API, which only Claude Enterprise organizations can use, returns one plugin. For an organization-owned plugin, two of its fields describe which version members run and two describe who gets it.

**`served_version_id`** points at the version members are served. You change it with `POST /v1/organizations/plugins/{plugin_id}`. An earlier version in this field is a rollback and a later one is a promotion, so one call covers both directions.

**`served_version_pinned`** becomes `true` after that call and stays `true` for good. A pinned plugin cannot be unpinned; it can only be pinned again, to the same version or a different one. A `true` value does not prove that anyone used the API. The plugin is also pinned when an administrator chooses a version in claude.ai, or when a member or administrator publishes a version into the plugin and the publish goes through.

**`organization_installation_preference`** is the organization-wide access value, one of `required`, `auto_install`, `available` or `not_available`. It is resolved in three steps: the plugin's own organization-wide setting if one exists, otherwise the default of the marketplace (the container that holds the plugin), otherwise `not_available`.

**`organization_installation_preference_inherited`** is `true` while the value comes from the marketplace default. Setting an organization-wide value on the plugin stops the inheritance. Removing that setting returns the plugin to the default.

These last two fields matter right after creation. A plugin created through the API holds no installation settings of its own, so it takes the marketplace's `default_installation_preference`. If nobody has set one, the plugin is `not_available` and stays hidden from members until you give it a setting or someone sets a marketplace default.